The Opus checkpoint block and the Haiku coding block, two Anthropic system prompts for the beta advisor tool, both send the executor model to the stronger advisor model on questions that involve no files:

```text
Call advisor for design, architecture, and risk questions where you won't touch a file.
```

Each goes on to say that when the response would be analysis or a recommendation with no other tool calls, the advisor call comes first. Only the Opus version adds an exemption for simple factual lookups and arithmetic, which the executor answers directly. Use the Haiku block for predominantly coding work and the Opus block only after observing under-calling.